# The `meeting:*:poll` scopes for single Zoom meeting polls

`meeting:write:poll`, `meeting:read:poll`, `meeting:update:poll` and `meeting:delete:poll` are the granular OAuth scopes for working with one Zoom meeting poll, as listed in `granular-scopes.md`, the scope reference of the partner-built Zoom plugin for Claude in anthropics/knowledge-work-plugins. In order, they cover creating, getting, updating and deleting a meeting poll. Every one of the four appears unsuffixed, with `:admin` and with `:master`. The create scope shows the pattern:

```
meeting:write:poll
meeting:write:poll:admin
meeting:write:poll:master
```